**Cost levers for a Claude eval run**

The cost levers are three ways to make a Claude eval run cheaper. The first is switching the judge, the model that grades outputs, to a cheaper model. The second is caching more aggressively. The third is trimming the input set to the discriminating cases, which are those that showed the most signal in the pilot run. They come into play when the estimated cost is not acceptable.